A Privacy Impact Assessment (PIA) and an AI impact assessment do not replace each other, so an activity in which an AI system makes or influences decisions about individuals likely needs both. The suggested approach is to run the AI assessment alongside the PIA with `/ai-governance-legal:aia-generation [activity]`. Claude is instructed to give this referral in Step 6, cross-plugin handoffs, of the use-case-triage skill, which belongs to the privacy-legal plugin in Anthropic's claude-for-legal GitHub repository.